Hannah leads a team of grant writers. Each writer drafts in a personal folder and consults a shared library of past proposals, which must stay as it is. She asks IT for a setup in Claude Desktop on third-party (3P) that supports both. The administrator sets `allowedWorkspaceFolders`, the managed configuration list of folders users may attach, to two entries:

```json
[{"path": "~/Documents/Claude"}, {"path": "/Volumes/Shared/Reference", "mode": "ro"}]
```

The first entry has no `mode`, so it defaults to `rw`, and `~` expands to each writer's home directory. The second is read-only: in a task in the Claude tab, the agent can view and search the reference folder but cannot modify it. In Code sessions other than SSH remote sessions, read-only covers Claude's file tools only and isn't enforced for shell commands.